**One of our MCP tools returns about 20 MiB. Can I just raise the result size limit on our self-hosted Claude Managed Agents server?**

Raising it won't help. The server refuses any response larger than 8 MiB, even when the setting is higher, so the tool has to return less.

The setting you mean is `mcp.max_result_bytes` (`CMA_MCP__MAX_RESULT_BYTES`). It sets how many bytes of a single MCP tool result a session holds on to, and the server discards whatever goes beyond that. Its default is `8388608`, which is 8 MiB and already equals the size above which responses are refused.

You can lower it so that sessions keep less of each result. The smallest allowed value is `1024`.